`client.beta.sessions.create` and `client.beta.sessions.events.send` are the two Python SDK calls that start an outcome, a rubric-graded goal, in Claude Managed Agents (beta). The first creates a normal session and the second sends it the outcome event. `RUBRIC_MD` is a Markdown string of criteria.

```python
session = client.beta.sessions.create(
    agent=AGENT_ID,
    environment_id=ENVIRONMENT_ID,
    async_tools={"type": "enabled"},
    title="Financial analysis on Costco",
)

client.beta.sessions.events.send(
    session_id=session.id,
    events=[
        {
            "type": "user.define_outcome",
            "description": "Build a DCF model for Costco in .xlsx",
            "rubric": {"type": "text", "content": RUBRIC_MD},
            "max_iterations": 5,
        }
    ],
)
```